Lucía asks Claude Code to upgrade a mobile app's dependencies, walks off to a meeting, and returns to find it waiting for approval of the second shell command. She wants long tasks to keep moving, but she is uneasy about commands running on her laptop with no review at all.

The `auto` permission mode fits, when it is available to her session. A permission mode determines how Claude Code approves tool calls, and `auto` runs without routine prompts. Before actions such as shell commands and network requests run, a background classifier checks that they align with what she requested, so the classifier does the reviewing in her place. Lucía can choose **Yes, and switch to auto mode** on a permission prompt, although that option doesn't appear on every prompt.